**Self-test: true or false on Voyage AI embeddings**

Voyage AI by MongoDB is the third-party embeddings provider that Claude Platform's embeddings guide covers, since Anthropic offers no embedding model. Judge each statement, then read the answer.

**1. Every model API key from MongoDB Atlas is sent to `ai.mongodb.com`.**
False. That host serves Atlas keys in general, but a key scoped to a geography goes to the endpoint for that geography.

**2. A developer whose key came from the Voyage AI platform has no guidance for moving to Atlas.**
False. The MongoDB documentation includes a migration guide for moving applications to the Atlas Embedding and Reranking API.

**3. Voyage AI models can be found on AWS Marketplace.**
True. MongoDB's seller profile is where they are listed.

**4. The `/v1/embeddings` endpoint of the Atlas Embedding and Reranking API returns a bare array of vectors.**
False. It returns an object, shown here for one input with the vector shortened:

```json
{
  "object": "list",
  "data": [
    {
      "object": "embedding",
      "embedding": [-0.013131560757756233, 0.019828535616397858],
      "index": 0
    }
  ],
  "model": "voyage-4",
  "usage": { "total_tokens": 5 }
}
```

The vectors sit inside `data`, where each item pairs its `embedding` floats with an `index`.

**5. The same response tells you how many tokens were used.**
True. Read `usage.total_tokens`. The `model` field beside it names the model.

**6. You must divide by vector length before comparing two Voyage AI embeddings.**
False. They arrive normalized to length 1, which makes the dot product equal to cosine similarity. In Python, NumPy's `np.dot` is enough to score document vectors against a query vector.